# Decision guide: which Archive Session request fits your platform

The Managed Agents beta endpoint for archiving a session has reference requests for three platforms. All three are POST requests whose URL ends in `/v1/sessions/$SESSION_ID/archive`, and all three send `anthropic-version: 2026-10-21` and `anthropic-beta: managed-agents-2026-04-01`. They differ in base URL and authentication.

**If you call the Claude API directly,** post to `https://api.anthropic.com/v1/sessions/$SESSION_ID/archive`. Authenticate with `Authorization: Bearer $ANTHROPIC_API_KEY`, send no body, and include `Content-Length: 0`.

**If you use Claude Platform on AWS,** the host includes your region: `https://aws-external-anthropic.$AWS_REGION.api.aws/v1/sessions/$SESSION_ID/archive`. Here curl signs the request with AWS credentials through two options, `--aws-sigv4 "aws:amz:$AWS_REGION:aws-external-anthropic"` and `--user "$AWS_ACCESS_KEY_ID:$AWS_SECRET_ACCESS_KEY"`. The reference request adds `x-amz-security-token: $AWS_SESSION_TOKEN` and names the workspace in a header, `anthropic-workspace-id: $ANTHROPIC_AWS_WORKSPACE_ID`.

**If you use Google Cloud (Anthropic managed),** the project and workspace are part of the path:

```
https://claude.googleapis.com/v1/projects/$ANTHROPIC_GOOGLE_CLOUD_PROJECT/locations/global/workspaces/$ANTHROPIC_GOOGLE_CLOUD_WORKSPACE_ID/invoke/v1/sessions/$SESSION_ID/archive
```

The bearer token comes from the gcloud command line, as in `Authorization: Bearer $(gcloud auth application-default print-access-token)`, and the request sends `Content-Length: 0`.

| Platform | Credential | Where the workspace appears |
|---|---|---|
| Claude API | API key as bearer token | Not in the reference request |
| Claude Platform on AWS | SigV4 signature plus session token | `anthropic-workspace-id` header |
| Google Cloud (Anthropic managed) | gcloud access token | URL path |